A 60-second margin decides when a cached Zoom token is replaced in the Node.js example from the Authentication Guide of the Zoom plugin for Claude. When a Server-to-Server OAuth token arrives, the example records its expiry time:

```javascript
this.tokenExpiry = Date.now() + (response.data.expires_in * 1000);
```

Later calls reuse the stored token if `this.tokenExpiry > Date.now() + 60000` holds, meaning over a minute of validity is left. If not, the code posts to Zoom's token endpoint with axios for a new token. This caching logic lives in a class named `ZoomAuth`.